Applying Claude API resource files to more than one organization or workspace calls for a separate lockfile per target, because `ant apply` rejects any lockfile recorded for an organization or workspace different from the one your credentials belong to. By default the CLI finds its lockfile by looking upward from the directory you're in. To bypass that search and select the right file for a given run, pass `--lock-file <path>`.